An agency account director, Noor, must brief her designers on Monday about which client graphics need rework. She has one afternoon, 200 files, and no wish to open them all to verify someone's vague notes.

A visual asset audit in Claude Cowork, where Claude checks a folder of images against written guidelines, gives her three things to work from. The first is a violation list grouped by type, where each item shows the filename, the issue, the guideline value against the asset value, and a confidence rating. One line might read:

```
email-header-march.png · banner is #0052B3 (guide: #004B9F) · high
```

The second is a count of compliant assets, such as 189 passing all checks. The third is a short "less certain" block naming the items worth opening herself. Noor can build the brief from the grouped list and spend her own time on that last block.